A sports-statistics chat service spreads traffic for Claude Sonnet 5.5 over two unlinked accounts. The developer suspects that conversations crossing between them lose earlier reasoning, but responses succeed and show no sign of it.

The suspicion is right. A `thinking` block from Claude Sonnet 5.5 stays with the account that produced it or a linked one, and it is dropped when another account sends it. Without the beta header, that drop is silent.

With the beta header on, the Claude API and Google Cloud Vertex AI report the block in this shape:

```
{"type": "thinking_dropped", "reason": "organization_binding_mismatch", "path": ...}
```

The `reason` value separates this case from others: `model_binding_mismatch` means the current model cannot read the block, and `prefix_binding_mismatch` means the history was edited. Logging `organization_binding_mismatch` entries shows the developer which conversations crossed accounts.